# Reference card: the boundaries of Claude Science auto-review

Auto-review is the Claude Science feature in which Claude checks its answer, figures, and files against the underlying code and output after an analysis in which it ran code. Its boundaries fall into four groups.

## Where it runs

It works on a computer, either at claude.ai or in the Claude desktop app. It does not run in Cowork or in scheduled tasks, and certain chats lack support for it. When a review fails to start, there are two fallbacks: select **Review** in the chat's activity panel, or ask Claude to check its work.

## How often it runs

- No more than once for each message you send.
- Up to 20 times per chat in 24 hours.

## What it may not catch

A finished review is not a guarantee, since it can miss things. Outside sources aren't checked. Files on your own compute, meaning your computer or a server, lab machine, or cluster you connected, can't always be opened. For a very long analysis, the review may cover only a portion.

## What it costs and how to stop it

Each review, and any fix after it, counts toward your usage. Auto-review doesn't pause when a chat switches from your plan's included usage to usage credits. A notice shows up above the message box at that point, offering **Turn off auto-review**. That control reaches beyond the current chat: it turns the feature off for all of your chats. It also halts an automatic review in progress in the chat you have open.